**Q: What actually renders my MCP App in Claude on iPhone and Android? And do I need a separate design philosophy for phones?**

On mobile, Claude displays MCP Apps, the interactive interfaces that appear in a conversation, inside a native WebView. On iOS that's `WKWebView`, and on Android it's `WebView`.

You don't need different principles, because the ones that guide MCP Apps on web apply on mobile too. What you do need are specific adaptations for the smaller viewport and for touch input. Examples include keeping interactive elements inside the safe area so the navigation bar and chat input don't cover them, and making tap targets in inline cards at least 44pt.